**Pre-launch checklist for an orchestrator on Claude Managed Agents**

Work through these items before an orchestrator (a frontier model delegating to lower-cost subagents) takes production traffic.

**Configuration**

- [ ] Multiagent orchestration is set up with an orchestrator agent and the subagents it can call, and a model is chosen for each.
- [ ] Work beyond one context window is divided into parts, one subagent or one session apiece.
- [ ] The orchestrator's model is justified. On Anthropic's defect-search benchmark, Claude Opus 5.5 with Claude Sonnet 5.5 subagents roughly matched one Opus 5.5 session per part at default effort for about a third less. Substituting Claude Fable 5.2 as orchestrator added 19% to the cost with about the same score.

**Evidence**

- [ ] The suite holds a few tasks from production logs, weighted like live traffic, each with an outcome check (ticket closed, tests pass, row count correct) and a recorded cost.
- [ ] Model tiers were baselined across effort levels, the plot of score against spend shows a gap that effort cannot close, and the re-run orchestrator beats the single model's whole curve.
- [ ] For routine work with a long cost tail, accuracy was measured too. Anthropic's result there counts only problems the delegated setup solved in every run.
- [ ] For coding with Claude Haiku 5.5 subagents, lower effort was tried first. On an internal benchmark, adding them to Opus 5.5 at `medium` with a short delegation prompt saved 32% per attempt and lost about 4 percentage points of pass rate (95% interval 1.3 to 7.1), about equal to mixing `low` and `medium` without subagents.

**Rollout**

- [ ] The winner ran in shadow on a traffic slice.
- [ ] The suite keeps running after cutover.